Whether the intervention is a drug or a device decides one regulatory citation in a drafted protocol: drugs cite 21 CFR Part 312, devices cite 21 CFR Part 812. The other listed citations are 21 CFR Part 50 on Protection of Human Subjects, 21 CFR Part 56 on Institutional Review Boards, the November 2016 ICH E6(R2) Guideline for Good Clinical Practice, and the 2013 WMA Declaration of Helsinki, with room for further relevant FDA or EMA guidance. This set is category F of the references in Step 4 of Anthropic's clinical trial protocol skill, kept in the life-sciences repository.